**Smallest working snippet to count prompt tokens for `claude-opus-5-6` in Python?**

Call `count_tokens` on `client.messages` in the Anthropic Python SDK, pass the `model` and the `messages`, and read `input_tokens` from the object it returns:

```python
from anthropic import Anthropic

client = Anthropic()
count = client.messages.count_tokens(
    model="claude-opus-5-6",
    messages=[{"role": "user", "content": "Hello, world"}],
)
print(count.input_tokens)  # 10
```

Anthropic's example shows `10` for this single user message, "Hello, world". The method exists so that you can count tokens before making the actual request. For the exact usage of a request you have already sent, read the `usage` property of the `client.messages.create(...)` response.